# Masnet for Claude: questions and answers

**What is Masnet in the Claude marketplace?**
It is a plugin for handling Chile's public procurement from Claude. According to its listing, users can search for and evaluate Mercado Público tenders (licitaciones), cite the tender documents (bases), ask questions of the document assistant KIM, and consult market prices and purchase orders.

**What comes with it?**
The plugin bundles the Masnet MCP connector with seven skills that teach each workflow. The connector's address is mcp.masnet.com. The skills are named masnet-primeros-pasos, masnet-licitaciones, masnet-bases-y-kim, masnet-mercado-y-precios, masnet-ordenes-de-compra, masnet-acciones-y-propuestas and masnet-configuracion.

**Are purchase order lookups limited to the user's own company?**
No. The masnet-ordenes-de-compra skill consults Mercado Público purchase orders through Masnet from two sides. It covers the orders a company receives, and it also covers the orders that an agency issues.

**Can the plugin deal with the company's settings in Masnet?**
It can propose changes to them, under one condition. The masnet-configuracion skill works only with an Administración connection, meaning an administration connection. Its description reads: "Proponer cambios en la configuración de la empresa en Masnet, solo con una conexión de Administración."

**When would that configuration skill be used?**
It is intended for cases where the person who administers asks to create, change or remove something in Configuración. Tags (etiquetas) are one of the items that its description names.